The pre-launch checklist for unified Claude, the merged chat and Cowork experience in Claude Enterprise, applies before both the pilot and the org-wide rollout. Admins send the announcement with the start date and where to ask questions; link the employee pieces What's changing for you, the Quick-start and the FAQ; give the helpdesk the IT cheat sheet; and name one person on each team who collects feedback. Admins can also swap in starter prompts that use their own connectors and files, since people adopt faster when examples look like their work.